**Downloaded files: two rules for the browser toolset**

Downloaded files in a browser toolset session (the toolset is in beta in Anthropic's Python and TypeScript SDKs) come with two handling rules. A downloaded file isn't read into Claude's conversation, and isn't run, until a person has decided that it should be. The directory that receives downloads is also kept unreachable from any other tool Claude can call. A shell tool and a file tool are both examples of tools that should have no access to it.